**Floor schematic caption in Claude for Manufacturing**

The caption beneath the Claude for Manufacturing floor schematic, an SVG redrawing of the plant floor, has four required parts. It names the density mode and the active cutoffs for OEE (overall equipment effectiveness), and it carries two notices: "State as of the last export, [timestamp]. Not live." and "Positions are approximate." The plugin's artifact style guide gives this example:

```html
<figcaption>Full view · good at or above 75%, poor below 60% (defaults, not confirmed for this plant) · State as of the last export, Aug 31, 2026 23:00. Not live. Positions are approximate.</figcaption>
```